**Four MCP server types compared**

Claude Code plugins can connect to Model Context Protocol (MCP) servers of four types: stdio (standard input/output), SSE (server-sent events), HTTP and WebSocket. The server types reference in the plugin-dev toolkit's mcp-integration skill (anthropics/claude-plugins-official) compares them as follows.

| Feature | stdio | SSE | HTTP | WebSocket |
|---|---|---|---|---|
| Transport | Process | HTTP/SSE | HTTP | WebSocket |
| Direction | Bidirectional | Server→Client | Request/Response | Bidirectional |
| State | Stateful | Stateful | Stateless | Stateful |
| Auth | Env vars | OAuth/Headers | Headers | Headers |
| Latency | Lowest | Medium | Medium | Low |
| Setup | Easy | Medium | Easy | Medium |
| Reconnect | Process respawn | Automatic | N/A | Automatic |

HTTP stands apart in two rows. It is the only stateless type, and it is the only one for which reconnection does not apply. The other three hold state, and each has a recovery method: stdio respawns its process, while SSE and WebSocket reconnect automatically.

On authentication, stdio relies on environment variables, HTTP and WebSocket rely on headers, and SSE is the only type listed with OAuth, which it offers alongside headers.

The latency ratings run from lowest for stdio, to low for WebSocket, to medium for both SSE and HTTP. Setup is rated easy for stdio and HTTP and medium for SSE and WebSocket. Of the two bidirectional types, stdio therefore has the lower latency rating and the easier setup rating.